Vikram Okeke is writing a parser for the reply he gets after creating an access set for Claude in Slack, and he needs to know which fields can be missing a value.

Create Bundle in the beta Claude Tag API answers with a `BetaClaudeTagBundle` object; a Bundle is a named set of access Claude can use in a Slack channel or workspace. The shape looks like this:

```json
{
  "id": "id",
  "created_at": "2019-12-27T18:11:19.117Z",
  "description": "description",
  "display_name": "display_name",
  "instructions": "instructions",
  "type": "bundle",
  "updated_at": "2019-12-27T18:11:19.117Z"
}
```

`type` is `"bundle"`, and real identifiers start with `capp_`. `created_at` and `updated_at` are date-times marking creation and the last change. `display_name` is always set. Vikram's parser must allow null for two fields, `description` and `instructions`, which are null when the Bundle has none.